**The `thinking` parameter (Claude API)**

`thinking` is the optional Claude API parameter that configures Claude's thinking. With `{"type": "adaptive"}`, Claude decides when to think and how much. With `{"type": "enabled"}`, called manual extended thinking, the developer sets a `budget_tokens` of at least 1,024. Thinking tokens count toward the `max_tokens` limit. The accepted `type` values depend on the model, and so does the behavior when `thinking` is left out of the request.

```json
"thinking": {"type": "adaptive"}
```